A skill, in Claude Desktop for Claude for Government, is a set of instructions that Claude loads when a task matches it. The instructions can come with scripts and resources, but those extras are optional, and instructions alone make a skill. The point of a skill is reuse: a user teaches Claude a workflow one time, and Claude can then apply that workflow on later tasks that match.